**Getting a customer-facing incident review without writing it from scratch**

After an incident, an operations team owes customers an account of what happened, how far the impact reached and who will fix it. Claude Cowork can produce that draft from the war room, the channel holding the incident's updates and decisions, before anyone forgets the details. Impact arrives as numbers, and remediation arrives with owners attached, so people only need to edit and send. This Cowork use case is called the support incident postmortem.